A backend engineer named Tomás logs the live output of several agent sessions into one file and can no longer tell which line came from which session. He also wants the unprocessed payload that the API streamed.

Each `StreamEvent` in the Python Agent SDK, the message for partial updates during streaming, carries what he needs. The dataclass has four fields. `uuid` uniquely identifies the event, `session_id` names the session, and `event` is a `dict[str, Any]` with the raw Claude API stream event data. The fourth, `parent_tool_use_id`, is always `None`.

```python
from claude_agent_sdk.types import StreamEvent


def log_line(message: StreamEvent) -> str:
    return f"{message.session_id} {message.uuid} {message.event}"
```

Tomás groups his lines by `session_id` and stores `event` as it came. These messages reach his code only when `ClaudeAgentOptions` has `include_partial_messages=True`.